**Q: Claude called `wait`, and now my slow job has finished. Do I put the job's output in the reply to the `wait` call?**

Keep them separate. With the wait tool (`wait_20261101`) in the Claude beta Messages API, the follow-up request carries two kinds of `tool_result` blocks. First, the `wait` call itself is a tool call, so it gets its own `tool_result`. Second, every result that is now ready goes back as a distinct `tool_result` whose `tool_use_id` matches the original call that started that work, not the `wait` call.

For example, if the model launched an export and an indexing job, then called `wait`, and both finished, your next request would hold three results: one answering `wait`, one tied to the export call's ID, and one tied to the indexing call's ID.